**Q: My single polling worker on our self-hosted Claude Managed Agents server works fine on my laptop. How should workers look in production?**

Start one container for each session and run `ant beta:worker run` inside it. A worker is the process that runs a session's tools, and the laptop experiment runs every session's tools in one process that also holds the environment key, so it suits only a local experiment.

Base the production setup on the spawn-script approach used for self-hosted sandboxes, with three changes:

1. **Environment key:** keep `ANTHROPIC_ENVIRONMENT_KEY` out of the session's container.
2. **Work item's secret:** pass this single-session secret instead, in a file named by `ANTHROPIC_WORK_SECRET_FILE`.
3. **Server address:** set `ANTHROPIC_BASE_URL` to an address that the container can reach.